Warp picked up an audience no one expected, according to Anthropic's case study: marketers and analysts who use the terminal as a way into internal CLIs and data tools, with an agent handling the parts they don't know. Olivia Johnston, a marketer at Warp, used Warp's agent with Claude to query internal data directly. She got answers in minutes that previously meant filing a request and waiting on the data team's queue.